`MODEL` and `EFFORT` head the constants in Anthropic's single-file Python example of an orchestration mode, a Claude API session switch for default fan-out to parallel subagents. Further constants bound the work: a 600-second request timeout, a 60-second bash timeout, 8000 characters per tool result, 15 turns for a subagent and 30 for the main loop. `DOC_TEST_MODE`, a test-harness flag left unset in real runs, lowers both turn limits to 1.

```python
MODEL = "claude-opus-5-6"
EFFORT = "xhigh"

REQUEST_TIMEOUT_SECONDS = 600
BASH_TIMEOUT_SECONDS = 60
TOOL_RESULT_MAX_CHARS = 8000
MAX_SUBAGENT_TURNS = 1 if DOC_TEST_MODE else 15
MAX_MAIN_TURNS = 1 if DOC_TEST_MODE else 30
```